The noise-floor test decides whether a change deserves a round when hill-climbing a Claude-powered app, that is, iterating on it against a fixed eval. The noise floor is the measured score movement that arises by chance. A change with a smaller effect ends up kept or reverted largely by luck, so it does not get a round. The test covers proposals from an analyzer subagent and changes written directly alike. A fix the user requested by name is the one exception: it runs anyway, and the round's status message says so if it is expected to land inside the floor.